When an app moves to a new Claude model, or when one of its routes is being tuned, the developer has to pick a value for effort, the Claude API setting that governs token spending on a response. The recommended method is to take real requests from the app, run each at all the levels, record tokens and elapsed time, and read what Claude wrote at each level. That procedure is called an effort sweep.